Administrators of a Claude Enterprise organization may find a notice in the claude.ai notification center after their AI security server has failed persistently. At that point Inference hooks have stopped checking everything: prompts, tool calls and, in beta, uploaded files. It makes no difference which type of check produced the failures, because all three feed one shared mechanism. What matters is that the webhook failures were sustained and attributable to the server. The mechanism that tripped is the Inference hooks circuit breaker.